**If I hook Claude Science up to our cluster, nothing from that machine ends up saved in the chat, correct?**

Not correct. When you connect your own server, lab machine, or cluster to Claude Science, code can use files where they already are, so the code works with them in place on that machine. The chat still saves several things:

- whatever Claude reads or copies from that machine
- whatever the code prints
- figures and previews of new files

For example, if code running on your cluster prints rows from a table, that printed output is saved in your chat even though the code used the table where it was.